**Why a headline figure needs a context line**

A figure such as 412 / 447 does not answer a question until something explains it, in the view of the Claude for Manufacturing plugin's style guide. The guide therefore pairs its key number with a label and a plain sentence of context. The number goes in `.stat-figure`, set in `--font-mono` at `--text-3xl` with `tabular-nums`; the label goes in `.stat-label`, and the explanation in `.stat-context`. Together they make up the stat tile:

```html
<div class="stat-tile">
  <div class="stat-figure">412 / 447</div>
  <div class="stat-label">Work orders joined</div>
  <p class="stat-context">35 unmatched, all inside a known export window gap.</p>
</div>
```